**I study classical Arabic. My impression is that Quran.ai only returns translations and has nothing on the language itself. Correct?**

That impression is mistaken. The Claude marketplace listing for the Quran.ai plugin names "deep Quranic language analysis" among the things that ground its responses, and it spells out four parts. The first is grammar. The second is root morphology, meaning how words are formed from their Arabic roots. The third is word-by-word meaning. The fourth is concordance, a way of finding where a word occurs across the text. Translations are there as well, along with verified Arabic Quran text and authentic tafsir (commentary on the Quran), according to the listing.